**One long-lived container for every job**

To save startup time, a developer at a 3D-printing service runs all of her model-repair agent's jobs in a single container. She passed that container the key that her job runner uses, as an ordinary environment variable.

Both shortcuts are risky in self-hosted Claude Managed Agents. If that key is an environment key, it can read events and post tool results in every session in its environment. Code that an agent runs can call the server with any credential that its sandbox holds, and roles limit only the requests that callers make with their own tokens. A script in one customer's job could therefore read or answer another customer's session.

She should run each session in a sandbox of its own and keep the environment key out of that sandbox. The getting-started stack and the Kubernetes deployment stack already do both.